**Q: My understanding is that PitchBook Premium in Claude gives any Claude user access to PitchBook's data. Is that right?**

Not as the listing describes it. PitchBook Premium in the Claude marketplace is presented as a product for PitchBook clients. Those clients can use it to search and analyze firms, deals, funds and key players within their AI workflows. It is powered by PitchBook's own MCP server, MCP being the Model Context Protocol, through which a server offers tools to an AI model. As for the benefits, PitchBook says the integration unlocks "trusted insights for confident decisions, actionable intelligence, and market benchmarking." That wording is PitchBook's claim about its product.